**Reading status codes after a Claude Tag channel removal**

A 404 on a second attempt to remove the same Slack channel from Claude Tag is expected, because the identifier starts returning 404 the moment the first request returns. A 400 signals a refusal instead. Among its causes are a target that is a group direct message and a channel holding configuration that the API does not manage. These responses belong to Remove Slack Channel in Anthropic's beta API, `DELETE /v1/organizations/claude_tag/slack_channels/{id}`.